The connection drops just as a veterinary discharge-notes app is renewing a clinic's Claude credentials, and the reply never arrives. May the app send the same request again?

In Linked billing, the Claude Platform OAuth beta feature that lets requests bill a customer, each refresh token (the secret exchanged for a new token pair) works once. A lone exception covers this case: a single repeat within 30 seconds, meant for recovering an answer that was lost. Past that window the outcome is severe. A refresh token resent more than 30 seconds after its first use ends the clinic's connection, and the clinic must be linked again.

The timing of a repeat therefore can't be left to infrastructure. The developer switches off automatic retries for the refresh request in the HTTP client and in any proxy along the way. Some retries after a failed refresh end the connection too.